An event ticketing company answers fan questions through Claude Opus 5.5 on Microsoft Foundry. While preparing for Claude Opus 5.6, an engineer looks for a request field that switches between quick and normal responses, hoping to toggle it per message.

Microsoft Foundry handles this differently from the Messages API pattern of sending or removing `speed: "fast"`. On Microsoft Foundry, the deployment sets the speed, so choosing a speed means choosing which deployment receives the traffic.

For a team migrating from Claude Opus 5.5, the choice has two sides. A `claude-opus-5-6` deployment runs at standard speed. Fast mode comes from keeping the existing `claude-opus-5-5-fast` deployment, which means that traffic stays on Claude Opus 5.5. The company could send its on-sale rush chat to `claude-opus-5-5-fast` and its emailed refund questions to `claude-opus-5-6`.